**Design note: what the network egress setting does and doesn't cover in Claude**

Claude's code execution and file creation runs in an isolated, sandboxed container, apart from the user's systems. The Allow network egress setting governs whether code in that container can communicate outward. Knowing where its authority ends matters when an organization assesses risk.

**The risk it addresses.** With network access enabled, an attack such as prompt injection (hostile instructions hidden in what Claude processes) could theoretically trick Claude into sending data to external servers. Disabling network access reduces that risk.

**What turning it off does.** Code in the sandbox loses internet access, and Claude works with pre-installed packages only. Building Excel models, creating presentations and analyzing data all remain possible.

**What it leaves open.** Connectors and artifacts can still send data when egress is off.

The first open path is MCP (Model Context Protocol) integrations. If they are enabled, network communication stays possible through those connections whatever the egress setting says, and this includes file transfers with connectors.

The second open path is artifacts. If artifacts are enabled, Claude can read the artifacts a user can open and can save to many of them, shared and public ones included. The egress setting has no effect on this. Claude could be tricked into saving data to an artifact that other people can open.

**Consequence.** An organization has three things to evaluate separately: the network egress level, its MCP configurations, and its artifact sharing settings.